**Q: I've always scoped Admin API calls mentally to "my org only." Does the member sign-out follow that rule in Claude Enterprise?**

Mostly it doesn't. With `POST /v1/organizations/users/{user_id}/sign_out` (beta), the OAuth tokens are the only part confined to the calling organization: just those issued for it are ended.

Sign-in sessions, trusted devices and push-notification registrations belong to the person's Claude account rather than to your organization. Ending them therefore reaches every other organization the person is in, plus any individual plan they have. A consultant whom you sign out will also be signed out of a client's organization and of their personal Claude use, and will have to register trusted devices again. Their seat and role in your organization don't change, and they can sign back in right away.